Under the citations checklist of the earnings-analysis skill (earnings-reviewer plugin, Anthropic's anthropics/financial-services repository), beat/miss analysis in an earnings update cites a consensus source such as Bloomberg or FactSet, with an "as of" date at the pre-earnings close. The company's reported results are cited to the earnings release or 10-Q. Current guidance is cited to the earnings call transcript or release, prior guidance to the previous quarter's materials, and both guidance sources are hyperlinked.